A volunteer-scheduling nonprofit has two tested connectors and an OAuth app still in **Testing**. Its developer would like to send everything to Anthropic in one go.

In the Signing in with Claude beta, the Claude Console's publish dialog box might display **Include your connectors**. There, before submitting, the developer selects up to 10 connectors whose servers use the app's client ID, each tested first on its test page. The Console submits them right after the app, and Anthropic can then turn on the **Continue with Claude** dialog box as soon as it approves the app.

That timing sets a condition. People who sign up through the dialog box need the Claude sign-in button to log in again, so the nonprofit should include connectors only if it can show that button to everyone as soon as the app's status is **Active**.